`RATE_LIMIT_EXCEEDED` means too many requests, according to the Canva Connect API reference in the canva-creator skill of Anthropic's small-business plugin, which gives Canva's hard limit as 100 requests per minute per token. The skill sets two responses. On the first hit in a session, Claude waits 60 seconds and retries once. On a second hit in the same session, Claude stops generating, does not retry, and asks the business owner how to proceed.